`$client->beta->vaults->archive` is the PHP SDK method that archives a vault in Claude Managed Agents (beta). A vault is the object that stores credentials for MCP servers and that sessions attach through `vaultIDs`. The method is called with the vault's ID as a positional argument, which is the `vlt_` value returned when the vault was created.

```php
$client->beta->vaults->archive($vault->id);
```